Letting an agent draft a release note while its deploy is still running depends on async tools in Claude Managed Agents, a feature with beta status on select models. Requests for it need the value `managed-agents-2026-04-01`. That value is an example of a general mechanism on Claude Platform: experimental features and new model capabilities can be used ahead of their arrival in the standard API by sending a beta header.